# How to rebuild an agent's final file from a Claude Managed Agents event log (Python)

A Claude Managed Agents session (beta) keeps a log of events, including an `agent.tool_use` event for the agent's tool calls. Replaying the calls that touched one file yields the last version of that file. These steps use the Anthropic Python SDK and a file named `brief.md`, with `session` being the session in which the agent worked.

1. **Read the log.** Iterate over `client.beta.sessions.events.list(session.id, limit=1000, betas=BETAS)`. The Claude Cookbook Outcomes guide published May 3, 2026 set `BETAS` to `["managed-agents-2026-04-01"]`.
2. **Discard unrelated events.** Skip an event when `ev.type` is anything other than `"agent.tool_use"`, or when the file name does not appear in `str(ev.input.get("file_path", ""))`.
3. **Branch on `ev.name`.** For `write`, replace your copy with `ev.input["content"]`. For `edit`, substitute `new_string` for `old_string` once, by passing `1` as the count to `replace`.
4. **Keep the events in order**, so that each edit applies to the text that existed before it.

```python
import anthropic

BETAS = ["managed-agents-2026-04-01"]
client = anthropic.Anthropic()

content = ""
for ev in client.beta.sessions.events.list(session.id, limit=1000, betas=BETAS):
    if ev.type != "agent.tool_use" or "brief.md" not in str(ev.input.get("file_path", "")):
        continue
    if ev.name == "write":
        content = ev.input["content"]
    elif ev.name == "edit":
        content = content.replace(ev.input["old_string"], ev.input["new_string"], 1)
```

When the loop finishes, `content` holds the final file. Print it to read the full prose. For a Markdown brief with bracketed source entries, the headings and sources alone can be shown like this:

```python
for line in content.splitlines():
    if line.startswith(("#", "[")):
        print(line)
```